**Which attribution ratings can lead to expedited FDA reporting**

Expedited FDA reporting applies to a serious adverse event that is unexpected and related to the study intervention, so the line between related and unrelated matters. An investigator's rating of Possible is already on the related side, along with Probable and Definite, while Unlikely and Not Related fall on the unrelated side. This grouping of the 5-point attribution scale is the reporting rule that Anthropic's clinical-trial-protocol skill, in the anthropics/healthcare repository, has Claude write into a protocol.